**One entry for a whole site, or one entry for a single branch**

To cover `docs.example.com` and `api.example.com` at once for an agent's web tool, list their parent, `example.com`. To cover only the documentation host and its own subdomains, list `docs.example.com`, which leaves `example.com` and `api.example.com` unmatched. Capitalization makes no difference to the comparison. Claude Managed Agents (beta header `managed-agents-2026-04-01`) applies this host-and-subdomains matching to the `allowed_domains` and `blocked_domains` settings of `web_search` and `web_fetch`.